**Q: If our staging workspace writes a prompt to Claude's cache, production can read it, since it's all one organization. Correct?**

That depends on the platform. On the Claude API, Claude Platform on AWS and Microsoft Foundry, the prompt cache is isolated per workspace. Staging and production each write and read their own entries even for byte-identical prompts, so production gains nothing from staging's write. Spreading one prompt's traffic over several workspaces lowers the hit rate in the same way, which is worth checking before you suspect the prompt.

On Amazon Bedrock and Google Cloud, the boundary is the organization. On no platform is a cache ever shared between different organizations.